How often the prompt cache restarts depends on how a long Claude API conversation is shortened. A sliding window in client code that drops the oldest exchange each turn edits the sent history each turn, so the cache restarts just as often. Shrinking history only on occasion limits restarts to those occasions. Two features behave that way: context editing restarts the cache only when it clears content, and server-side compaction restarts it only when it summarizes.